Claude for iOS, Anthropic's Claude app for Apple's mobile operating system, supports four features that reach into the system itself. They are the Claude widget, the "Analyze Photo with Claude" control, the "Ask Claude" App Intent, and the ability to use that intent inside iOS Shortcuts. The widget sits on the Home Screen or in Today View, the control lives in Control Center or on the Lock Screen, and the intent is reachable from Siri, Spotlight search and the Share menu. All four are available on iOS 18 and above.